Claude Code, as an agentic tool, spends more tokens per task than chat does, according to Anthropic's October 27, 2026 article on Claude Code costs on Google Cloud. The reason given is the kind of work involved. Chat is a question-and-answer conversation, while Claude Code carries out multistep work: it reads files, runs tools and reasons across a whole task.